The maintainer of an open-source chatbot framework wants one integration test that shortens a long chat and continues it, with a single model choice across every Google Cloud and Microsoft Foundry backend the project targets.

The test exercises on-demand compaction, a beta Messages API feature. It sends a conversation with `"compaction": {"type": "summarize"}` and the `compact-2026-09-04` header, then puts the returned `compaction` block first in the next request, which also carries the header.

Seven models support the feature on all four offerings, meaning Claude Models on Google Cloud (Anthropic managed and Google managed) and Microsoft Foundry (hosted on Anthropic and hosted on Azure). They are Claude Opus 5.5, Claude Opus 5, Claude Opus 4.8, Claude Sonnet 5.6, Claude Sonnet 5.5, Claude Sonnet 5 and Claude Haiku 5.5. Any one of them suits the shared test. The other ten models on the Google Cloud list are not listed for Azure hosting.